A shared paging utility at a car-rental company reads `has_more` from each response to decide whether to continue. It served every list of Claude organization data well until a new feature listed sessions, where the field turned out to be absent from the response.

The Compliance API has two pagination schemes, cursor (`after_id` and `before_id`) and page token (`page`), and both normally report `has_more` so a client knows when to finish. The session endpoints, local and remote alike, are the exception. They return `next_page` and no `has_more`.

For those endpoints the utility needs a second stop rule: send the returned `next_page` value as `page` on the following request, and end the walk when `next_page` is `null`. Other paginated endpoints, such as activities, chats, users, and groups, keep the `has_more` check.